**What is `keep-names.sh` actually for in self-hosted Claude Managed Agents? Can I skip it on a Docker Compose upgrade?**

Don't skip it. The script writes your database and volume names into `.env`. When they're absent, Compose halts with:

```text
required variable CMA_PG_USER is missing a value
```

The remedy for that error is to run `keep-names.sh` again. Filling in the gap by hand during an upgrade is risky: if `CMA_PG_USER` is the only variable you set, or if a volume name is wrong, the stack starts with an empty database. Manual entry is appropriate in one case, when the script's own error message asks for names, and then you add them to the old `.env`.